The math-olympiad skill describes an archetype for how its deep mode, the single-agent fallback used after an abstention, tends to succeed. A focused agent receives the proven-so-far state plus a note such as "one case of Lemma 5 is open," and it finds a 3-line argument that the case split had been obscuring. According to the skill, this often takes under 10 minutes with almost no computation. Deep mode, the skill says, is about giving the problem sustained attention, not throwing compute at it.